**Q: I administer Claude Desktop on third-party (3P) and provision servers with `managedMcpServers`. Do they show up in Chat, and will every tool call prompt the user?**

A: The MCP servers you provision through `managedMcpServers` are available in Chat conversations, with the same tool permissions and approvals that apply in tasks. Don't assume a prompt on every call, though, because there are three exceptions:

- A plugin's mod can skip the prompt when it calls a tool that has no policy.
- The built-in web search runs without a prompt.
- In Claude Desktop 20.3155.0 or later, some read-only tools also run without a prompt.

The first exception is limited to tools that have no policy set for them.